`ant beta:worker` is the exception to AWS routing in the Anthropic CLI: it doesn't read the Claude Platform on AWS settings. The rest of `ant` follows them. After you configure the platform, for example with `AWS_REGION` and `ANTHROPIC_AWS_WORKSPACE_ID`, every other command goes to the AWS gateway, and that includes `ant apply`, which syncs resources kept as files in your repo. AWS support needs `ant` 1.42.0 or later, and `ant apply` needs a newer version than that.